Does a rejected beta value mean that the beta is unknown to the Claude API, or that your organization has not been enabled for it? The response will not say. A nonexistent value and a value that is not enabled for the organization both lead to HTTP 400 `invalid_request_error` with identical text, so both possibilities need checking. The shared message is ``Unexpected value(s) `<value>` for the `anthropic-beta` header.``